Keeping school spaces accessible only to authorized users, while making the experience feel more natural, is the purpose of a set of verification flows that work through conversation. Claude powers these flows for the education company ClassDojo. Anthropic's case study of ClassDojo lists this use under the heading Safety and Identity Verification.